A corporate development associate is handed a financial model that Claude drafted and wants to know which rulebook its formulas came from before she reviews it. The answer is a file called `formulas.md` in Anthropic's anthropics/financial-services GitHub repository. It belongs to the 3-statement-model skill of the model-builder agent plugin and sits at this path:

```
plugins/agent-plugins/model-builder/skills/3-statement-model/references/formulas.md
```

The file, titled "Formula Reference", opens with an instruction to Claude: "Use the formulas outlined in this reference document unless otherwise specified by the user." Its formulas are therefore defaults. If the associate's team defines a ratio differently, she can specify that definition and it takes the place of the default. Where she says nothing, the file's versions of gross profit, margins, credit ratios, working capital and the supporting schedules are the ones Claude is told to apply.